**Just rotated the billing key that Claude uses from Slack. Can I kill the old key at the vendor immediately, and do running tasks need a restart?**

Hold off on revoking it. After you rotate a Bundle credential's secret through the Claude Tag API, which is in beta for Claude Enterprise organizations, Claude Tag begins using the new secret within about a minute. That switch also covers work already in progress, so running tasks pick up the new value. Because the change isn't instant, wait a few minutes before you revoke the old secret at the outside service. In an automated rotation, put that delay between the update call and the revocation step.